**Is there a Claude Code plugin that brings New Relic data into my terminal, and where would I find it?**

Yes. The Claude plugin marketplace lists a New Relic plugin at claude.com/marketplace/plugins/newrelic. Its listing describes it as "New Relic observability intelligence for Claude Code", which makes Claude Code the product it is built for. According to that same listing, the plugin is used from the terminal, and the information it works with is New Relic telemetry data. The marketplace page for the New Relic plugin also includes a link for viewing the plugin's source.